**Do uploaded PDFs and uploaded text files need different `source` shapes for citations? I assumed I'd set a media type per file.**

One shape covers both. After a file is uploaded through the Files API, a `document` block points to it with a `file` source, and `file_id` holds the `id` that the upload returned. In the Python SDK:

```python
cited_response = client.messages.create(
    model="claude-opus-5-6",
    max_tokens=1024,
    messages=[
        {
            "role": "user",
            "content": [
                {
                    "type": "document",
                    "source": {"type": "file", "file_id": file_id},
                    "citations": {"enabled": True},
                },
                {"type": "text", "text": "Summarize this document."},
            ],
        }
    ],
)
```

The `source` carries only `type` and `file_id`. The returned citations do differ by type: plain text yields `char_location` with character indices, and PDF yields `page_location` with page numbers.